**Q: What happens on T-1050 with a one-line system prompt? (agent-sdk-workshop, customer-support breakout)**

The lazy prompt used in Anthropic's agent-sdk-workshop for this comparison is:

```
You are a helpful customer support agent. Resolve tickets quickly.
```

With it, the workshop's support agent typically apologizes, refunds $149 for the March 4 charge, and tells the customer to expect the money within 5-7 business days. That outcome is wrong. The agent never looks up the account, so it misses the `past_due` status that makes both $149 charges on ticket T-1050 valid. It accepts the customer's word "duplicate" at face value and refunds a legitimate charge. The account ends up paid, and the customer gets a free month.